**When to use `anthropic/maxResultSizeChars`**

The `anthropic/maxResultSizeChars` annotation, set under `_meta` in a tool's `tools/list` entry, is meant for Model Context Protocol (MCP) tools whose output is large by nature and still needed. Database schemas and full file trees are typical cases. If such a tool has no annotation, Claude Code applies its default threshold of 50,000 characters: a successful result that runs longer is saved to disk, and the conversation receives a reference to the file in place of the content.